**I'm writing a parser before I make any real calls. What does the Claude API send back when fetching a spend limit succeeds?**

A successful call to Get Spend Limit (`GET /v1/organizations/spend_limits/{spend_limit_id}`, beta organization API) returns HTTP 200 with a `BetaSpendLimit` object. The example response has ten top-level fields: `id`, `amount`, `auto_raise`, `created_at`, `currency`, `is_enabled`, `period`, `scope`, `type` and `updated_at`.

The `type` field is set to `"spend_limit"`. Two of the fields, `auto_raise` and `scope`, are nested objects in that example, while `created_at` and `updated_at` are timestamp strings such as `"2019-12-27T18:11:19.117Z"`. Apart from the boolean `is_enabled`, the remaining top-level values are strings.